After a morning of editing network settings, an engineer on a travel-planning product is still stuck. Her agent runs on Claude Managed Agents (beta, header `managed-agents-2026-04-01`) in a cloud sandbox with `limited` networking, and its code gets `Access restricted by network policy. Contact IT Administrator.` with status 403 when it calls the Claude API. She keeps adding hostnames to the list of hosts that the environment allows, and nothing changes.

That list is `allowed_hosts`, spelled `allowedHosts` in the Java and PHP SDKs and `AllowedHosts` in C# and Go. It has no effect here, because the 400 and 403 sandbox-restriction errors come from the Claude API itself. No added hostname removes them. She should stop editing the list and move the rejected Claude API calls out of the `limited` sandbox.